Some organizations on Claude Platform turn down the `ant` CLI's `--admin` sign-in, reporting `This organization doesn't allow signing in without an API key`. Administration from the terminal is still possible if you accept a token that can manage the organization and cannot call Claude. To get one, repeat the sign-in commands and pass `--scope "org:admin"` where `--admin` stood. Neither form is the way in for organization webhooks, which have their own sign-in method.